The founder of a small tutoring startup needs an ordinary meeting window in a Windows app, and soon. He also wonders whether the quick route will block the sepia filter and detachable tutor window on his wish list.

The Zoom plugin's Meeting SDK (Windows) skill, in the partner-built area of anthropics/knowledge-work-plugins, recommends the SDK-rendered approach (`ICustomizedVideoContainer`) for standard meeting applications, for rapid development with less code, and for cases needing no pixel-level access. His first release fits that description.

Both wish-list items fall under its limitations. The app gets no access to raw video frames, cannot apply custom filters or effects, and cannot render video in its own graphics engine. Each container has a single rendering surface. Individual videos cannot be popped into separate windows, because video elements are regions within one container. The filter and the detachable window would need the self-rendered or hybrid approach.